**Minimum cacheable prompt, before and after**

The minimum cacheable prompt, the shortest length that prompt caching accepts, is 512 tokens on Claude Opus 5.6. Claude Sonnet 5 requires 1,024 tokens, twice as many. The minimum also falls for anyone migrating from Claude Opus 4.8, 4.7, 4.6, 4.5 or 4.1. Prompts that used to be too short can now be cached, and no code change is required.